Total revenue must come out the same whether it is added up by product or by geography, and both sums must match the total revenue figure. Percentages must add to 100%, and growth rates must be computed correctly. Claude is told to confirm these three points when building a company's Excel revenue model under the initiating-coverage skill, which sits in the equity-research plugin of Anthropic's financial-services repository. They are listed under Verification in Task 2, Step 2, directly after the geography table.